Zipping a large custom Agent Skill doesn't help it fit, because the Claude Skills API measures an upload by the uncompressed total of all its files, and the ceiling is 30 MB. A different number, 20, governs use: a Messages API call with 21 Skills in its `container` would exceed it. These values are the maximum Skill upload size and the maximum Skills for each request.